By Jonas's count, his team's video-editing app has forty features and the main rival has thirty-two, all tallied from the rival's marketing site. Buyers keep choosing the rival anyway.

Anthropic's product-management plugin addresses this in its competitive-brief skill, which gives several tips for comparing features. Ratings should come from real product experience, customer feedback and reviews, and not just marketing claims. Features exist on a spectrum, so "Has feature X" is less useful than "How well does it do X?" The comparison should be weighted by what matters to target customers rather than by total feature count. Each capability area, meaning a group of related features, should include a "why it matters", because not all features matter equally to buyers.

For Jonas, that means using the rival's product, reading its reviews, grading quality, and giving most weight to what his target customers care about.